Halima manages a small integrations team and is writing a checklist for new hires. One question keeps coming up: when an app fetches, adds, changes or removes something in Zoom, which verb belongs in the permission string?

For Conference Room Connector (CRC) and Contact Center address book endpoints, the Zoom plugin's granular scopes reference in Anthropic's knowledge-work-plugins repository follows one mapping. The action, which is the second colon-separated part of a granular OAuth scope, is `read` for Get and List endpoints, `write` for Create, `update` for Update and `delete` for Delete.

Her checklist can show it with managed rooms:

```
crc:read:room:admin         # Get a Managed Room
crc:read:list_rooms:admin   # List Managed Rooms
crc:write:room:admin        # Create a Managed Room
crc:update:room:admin       # Update a Managed Room
crc:delete:room:admin       # Delete a managed room
```

Creating and changing are separate actions in these tables, so `write` goes with Create endpoints and `update` with Update endpoints.